**What does a Claude Platform workspace ID look like? I assumed the default workspace doesn't have one, since nobody created it.**

Workspace identifiers on Claude Platform begin with the prefix `wrkspc_`. A full ID looks like this:

```
wrkspc_01JwQvzr7rXLA5AGx3HKfFUJ
```

Your assumption about the default workspace is mistaken. The default workspace, which every organization has, carries a `wrkspc_` ID just as the workspaces you create do. If your code stores or recognizes workspace IDs by that prefix, the default workspace's ID fits the same pattern. One place to see it is the `anthropic-workspace-id` response header, which carries that ID on API responses for the default workspace.